**Video Session Quality Predictor**

"Video Session Quality Predictor" is the second of five scenarios in the Zoom plugin's `probe-sdk` skill, part of the partner-built section of Anthropic's knowledge-work-plugins repository on GitHub. It pairs the diagnostic results of the Zoom Probe SDK with the user experience of a Video SDK session. Capability checks determine two defaults, the video quality and the renderer path. When network quality is poor, the app falls back to an audio-first profile.